During a pilot, a school district's administrator copied one shared key file onto each teacher's laptop. Every teacher already has a Google Workspace account, and he would rather have them log in as themselves.

In-app Google sign-in in Claude Desktop on 3P, with Google Cloud's Agent Platform (formerly Vertex AI), fits this. He sets `inferenceVertexOAuthClientId` to the ID of a Desktop-app Google OAuth client, which enables Sign in with Google instead of a credentials file. The client's secret goes in `inferenceVertexOAuthClientSecret`. Both keys are strings available since version 1.2581.0. Google does not treat secrets of Desktop-app clients as confidential, so the Admin Console can set the secret.

In the configuration window, these are the **Google OAuth client ID** and **Google OAuth client secret** fields under the **Interactive sign-in** credential kind. Before Claude Desktop 19.28495.1, their names start with **Vertex OAuth**.